**With a key or without: two versions of the EFS data controls call**

Platforms that offer Claude on Google Cloud with Enterprise Frontier Safeguards (EFS, in beta) declare their storage to Anthropic through the data controls API. The Python SDK call differs by one argument, depending on whether the platform has its own customer-managed encryption key (CMEK).

**No key.** The `cmek` argument is omitted altogether:

```python
client = anthropic.Anthropic()

controls = client.beta.organization.providers.google.projects.data_controls.update(
    "123456789012",
    storage={
        "type": "enabled",
        "buckets": {
            "us": {
                "project_number": "BUCKET_PROJECT_NUMBER",
                "bucket_name": "YOUR_BUCKET_US",
            },
        },
    },
)
```

The positional value is the number of the project that calls Claude. Each region's `bucket_name` and `project_number` describe the bucket and come from Terraform's output.

**Own key.** The same call gains:

```python
    cmek={
        "type": "enabled",
        "external_key_ids": {"us": "ekey_011CZkZFr7KpXc4nMgSvQh3w"},
    },
```

Three tasks come before it, in this order:

1. The platform makes a Cloud KMS key ring in a location that suits its data residency rules, then runs `gcloud kms keys create` with `--purpose=encryption --protection-level=hsm`. A single key can serve more than one region.
2. It grants the EFS key service access to the key, repeating the grants for every region that the key serves.
3. It calls `client.organization.external_keys.create` with a `display_name` and a `provider_config` whose `"type"` is `"gcp"` and whose `key_name` follows `projects/KEY_PROJECT_ID/locations/LOCATION/keyRings/KEY_RING/cryptoKeys/KEY`. The `id` in the response starts with `ekey_`.

That Anthropic-issued ID, rather than the Cloud KMS path, is what `external_key_ids` holds for each region. Both versions of the call run with an admin token from the `ant` CLI.